Parking-garage software at one vendor is split between a Java billing backend and a Rust service that reads gate events. Both are about to call Claude through the company's AWS account, and the two developers can't agree on what the client is called, because each sees a different name.

Both are right. The SDK client for Claude Platform on AWS, known as `AnthropicAWS` and currently in beta, is named differently in each SDK language. The Java backend uses `AwsBackend`, and the Rust service uses `aws::Client`. The other language-specific names are:

- TypeScript: `AnthropicAws`
- C#: `AnthropicAwsClient`
- Go: `anthropicaws.NewClient()`
- PHP: `Anthropic\Aws\Client`
- Ruby: `Anthropic::AWSClient`

Capitalization differs from one language to the next: Ruby writes `AWSClient`, while C#, PHP, Java and TypeScript write `Aws`. All of these target Claude Platform on AWS, whereas Amazon Bedrock has separate clients.